Dmitri copied chat, transcription and video snippets from an old project into a bot built on version 2.4.12, and several method names no longer match what he sees. The Zoom plugin's video-sdk/linux skill, in the anthropics/knowledge-work-plugins repository, lists four such changes for Zoom Video SDK 2.4.12 on Linux.

| Earlier call | SDK 2.4.12 call |
|---|---|
| `message->getSenderUser()` | `message->getSendUser()` |
| `info->getSpeaker()` | `info->getSpeakerName()` |
| `sender->send()` | `sender->Send()` |
| `user->getVideoStatus()` | `user->GetVideoPipe()->getVideoStatus()` |

Two of these are more than renames. `getSpeakerName()` returns a `const zchar_t*` directly, and video status is now reached through the user's video pipe. The change to `Send()` is only a capital S, which is easy to miss. The skill cautions that method signatures change between SDK versions, so Dmitri should verify each call against the current SDK headers.